**A source-grounding prompt for Claude**

Source grounding means having Claude cite where each claim came from. Claude Academy suggests this prompt, sent in the conversation after Claude has generated an output:

```text
For each factual claim in your answer, tell me where it came from. Quote the exact passage from the source and include the link or page number. If a claim comes from your general knowledge, label it "unsourced" so I know what to check first.
```

It requests an exact quotation plus a link or page number for each factual claim, and an "unsourced" label on anything drawn from general knowledge.